**Appending `response.content` to the history in Python**

`response.content` is the full list of content blocks in a reply from the Claude API's `client.messages.create()`. When Claude decides to use a tool (a function described in the request), this list typically holds a text block and a tool use block. Appending the whole list as the `content` of an assistant message adds the reply to the `messages` history with both blocks preserved. Keeping both is crucial for maintaining the conversation context in subsequent API calls.

```python
messages.append({
    "role": "assistant",
    "content": response.content
})
```